**Choosing a header when moving clouds**

A travel-booking assistant on the Claude API lets Claude search fares through a remote tool server, and its requests send the beta header `mcp-client-2026-09-15`. The company now plans deployments on Claude Platform on AWS and Microsoft Foundry, and the developer intends to copy the configuration unchanged.

The header needs attention first. The assistant relies on the MCP connector, the beta Messages API feature for remote Model Context Protocol servers, and its required headers differ by platform. On Claude Platform on AWS and Microsoft Foundry, the header must be `mcp-client-2026-11-21` or `mcp-client-2025-11-20`. The value `mcp-client-2026-09-15` is not listed for either one.

Both of those headers are also accepted on the Claude API and on Claude Models on Google Cloud (Anthropic managed). The developer can therefore use one of them, such as `mcp-client-2026-11-21`, across all three deployments.